Ben tests software for a small company and has found that signing in fails. His note says "login doesn't work," which tells nobody how to see the failure or what should have happened.

The content-rich debugging prompt example for Claude Code in Anthropic's guide "Scaling agentic coding across your organization" shows a fuller form, with numbered reproduction steps:

1. Start the application with `npm run dev`.
2. Navigate to `http://localhost:3000/dashboard`.
3. Enter the test credentials.
4. Click "Sign In".
5. Observe the 500 error in the browser network tab.

It then contrasts expected with actual behavior. Expected: the user logs in, receives a JWT token, and is redirected to `/dashboard` with a 200 status. Actual: the attempt returns a 500 status with an "Authentication failed" message, and the user stays on the login page.